**How do I make the worker try the mount again?**

*New here. My Claude Managed Agents session (self-hosted, with a memory store) is `idle` with `requires_action`, and the worker log shows a mount error. Is there a retry button?*

The retry is `user.interrupt`. Sending it to the stuck session puts the session's work back in the queue, and whichever claim comes next attempts the mount again.

Do the repair on the worker host before you send it. The log line tells you what's needed: for example, removing a directory left by a killed worker (its unsynced edits are lost), or making `/mnt/memory` writable for the worker user. The interrupt only triggers another attempt, so the underlying cause has to be gone by then.